`mpy_repl.py`, a script used by the m5-onboard skill in Anthropic's cwc-makers plugin, wraps paste mode for the MicroPython REPL (the interactive prompt) on M5Stack devices. According to the skill, multi-line blocks need paste mode because sending `try:`/`except:` line by line makes the REPL accumulate indentation forever. The wrapped sequence is Ctrl-E to enter paste mode, sending the block, and Ctrl-D to execute it.